**Q: Quick one: what thinking mode does Claude Fable 5.2 use if I omit the `thinking` key?**

Adaptive. On Claude Fable 5.2, a Claude API request with no `thinking` key already runs with this configuration:

```json
"thinking": {"type": "adaptive"}
```

Leaving the key out therefore doesn't turn thinking off, and writing it explicitly matches what the request was already doing. That helps when you test preserved thinking, the check that the conversation before each replayed `thinking` block is unchanged. You can add `{"type": "adaptive"}` with a `block_binding` object to a captured request, under the `thinking-binding-controls-2026-08-01` beta header, without changing its thinking mode. Avoid type `enabled`, which is a 400 on Claude Fable 5.2.